# Following three tool calls through a Managed Agents session

A tool call in Claude Managed Agents (beta) passes through a permission policy, the setting that decides whether the call may run. Policies reach three kinds of tools: the agent toolset (`agent_toolset_20260401`), MCP toolsets (`mcp_toolset`) and custom tools. Each policy has one of three types: `auto`, `always_ask` or `always_allow`. Tracing a few calls shows how the types differ.

**First call: an agent toolset tool under `always_allow`.** No check takes place, and the call runs.

**Second call: an MCP tool under `always_ask`.** This call stops and waits until you approve it. Every later call under the same policy waits in the same way, which makes `always_ask` the exact reverse of `always_allow`.

**Third call: a custom tool under `auto`.** Here the server makes a determination, with three possible results: it allows the call, denies it, or asks you. On Anthropic-hosted Claude Managed Agents, you aren't billed for these checks. The custom tool adds one duty, because the code that executes it belongs to your own application. Your application should read the call's outcome first and only then run the tool. Had no policy been set, the custom tool would have taken the API default for custom tools, `always_allow`.

**A call that never happens.** Suppose a fourth tool was disabled. It produces no call to trace, since disabling takes a tool away from the agent entirely. A permission policy does a narrower job: it governs when a tool that is still enabled gets to run.